A revoked `ANTHROPIC_ENVIRONMENT_KEY` is no longer accepted from the next call the worker makes. In self-hosted Claude Managed Agents (beta) sandboxes, this key is the environment service key, which lets your worker poll its environment's work queue and submit results to sessions. Every request is checked for revocation, and that is why the cutoff arrives with the worker's next request. Generate a replacement key when you revoke the old one.